`/steward` is a Claude Code command that starts a watch on a pull request without running a review first. A watch is Claude's ongoing work on failing checks, merge conflicts, and reviewers' comments, carried out from your session. The command is for a pull request that is your own and already open. Check out that pull request's branch, then type this at the Claude Code prompt:

```text
/steward
```

Use it only where you trust everyone who can merge to the base branch or push to your branch.